`ZOOM_MCP_ACCESS_TOKEN`, `ZOOM_DOCS_MCP_ACCESS_TOKEN` and `ZOOM_WHITEBOARD_MCP_ACCESS_TOKEN` are the environment variables that hold bearer tokens for the MCP servers bundled with the Zoom plugin for Claude (`partner-built/zoom-plugin`). The first and third each take a Zoom user OAuth access token, and the second takes a Zoom Docs MCP access token. They are exported before the servers are used, for whichever Zoom surfaces Claude should use.

```bash
export ZOOM_MCP_ACCESS_TOKEN="your_zoom_user_oauth_access_token"
export ZOOM_DOCS_MCP_ACCESS_TOKEN="your_zoom_docs_mcp_access_token"
export ZOOM_WHITEBOARD_MCP_ACCESS_TOKEN="your_zoom_user_oauth_access_token"
```